**I tried to resume a paused turn with `"messages": []` and got a 404. Should I throw away the paused reply and ask again?**

Keep it, because the paused reply is part of the recovery. On a Claude API message thread (beta, `message-threads-2026-08-12`), a response with `stop_reason: "pause_turn"` is normally resumed by a continue request with an empty `messages` list. Threads are short-lived and best-effort, so that request can return a 404 error.

In that case, replay: send a new request with `"thread": {"type": "create"}`, your `system` and `tools`, and the full conversation, including the paused response. Carry on from the new response `id`. The SDK thread helper performs this replay itself. Requests that enable Resumable Messages (beta) follow different steps.